`outputConfig.effort` in the Java and PHP SDKs, and `OutputConfig.Effort` in C# and Go, correspond to `output_config.effort` in the Claude API. The setting takes over control of thinking depth when a request leaves extended thinking (a manual `budget_tokens` value) for adaptive thinking, supported on Claude 4.6 and later models and Claude Mythos Preview. Don't convert the former budget into a level. Begin from Anthropic's recommended effort levels, then compare levels on your own evaluations. The Python SDK form, with `high` as an example:

```python
thinking={"type": "adaptive"},
output_config={"effort": "high"},
```